An engineer at a design studio already captures participants' video in Zoom meetings. Now she wants the mockups that a colleague shares on screen, and she'd like them saved to disk for inspection.

The Zoom Meeting SDK for Windows uses the same `IZoomSDKRenderer` pattern for both. The renderer receives a participant's screen share frames through `subscribe(userId, RAW_DATA_TYPE_SHARE)`, in place of `RAW_DATA_TYPE_VIDEO`. Frames arrive in YUV420 format at the renderer's delegate. In the example from the partner-built Zoom plugin in Anthropic's knowledge-work-plugins repository, saving is optional and happens only after a successful subscription, through the `enableFileOutput` method that the example defines on its `ZoomSDKShareRendererDelegate`.

```cpp
err = g_shareRenderer->subscribe(userId, RAW_DATA_TYPE_SHARE);
if (err == SDKERR_SUCCESS) {
    // Optionally save to file
    g_shareDelegate->enableFileOutput("share_capture.yuv");
} else {
    std::cerr << "Failed to subscribe: " << err << std::endl;
}
```